**I archived a Managed Agents session with a workflow still going, and my stream listener never saw the run end. Is it still running?**

It has ended. When an archive succeeds in Claude Managed Agents (beta), each open workflow run (an execution of the agent's multi-agent program) finishes with the result `{"type": "stopped"}`. The closing events aren't delivered on the stream, though. That covers the run's `workflow_run.status_ended` and the `workflow_run.phase_ended` of any phase that was open at the time. List the session's events to read them.

Deleting behaves differently. After a successful delete, no `workflow_run` event reports that the session's runs ended, so a client waiting for one would never get it.